The Google Tag Manager by Markifact plugin for Claude includes three components, as shown under "What's included" on its claude.com marketplace listing. The first is a connector named Markifact, which connects to api.markifact.com. The other two are skills: getting-started, which covers onboarding and the plugin's workflow, and google-tag-manager, which covers working with Google Tag Manager (GTM) through Markifact.